**Q: Seeing `"interrupted"` as the result on `span.outcome_evaluation_end`. What sets that in Claude Managed Agents (beta)?**

A `user.interrupt` sent while an outcome is active. An outcome is the rubric-graded iterate loop that you start with a `user.define_outcome` event. Interrupting during one halts the agent, forces the session into `idle`, and also marks `span.outcome_evaluation_end.result: "interrupted"`.

The marking doesn't happen at a budget pause. When the session is idle with `stop_reason: budget_reached`, the interrupt is accepted and ignored, so it leaves the outcome untouched. Code that waits for the `"interrupted"` result after sending an interrupt should handle that case separately.